**Context editing (beta) on the two Sonnet versions**

Context editing, in beta on the Claude API, can remove old tool results from a conversation. What differs between models is advance notice. Claude Sonnet 5.5 receives a warning before the results are cleared, and Claude Sonnet 5.6 receives none. Since the API returns no error for this, the change is easy to miss during a migration. If your agent runs on Claude Sonnet 5.6 with context editing, check that it saves the tool results it needs before they are cleared.